A weeklong project and a quick reply can begin in the same place when all messages go through one ongoing thread. Anthropic uses this arrangement in an app where Claude works as a proactive agent: the person types or speaks into the thread, and the agent is the one that comes to the person first. That app is Claude Duet.